**Should I add a "please continue" message after a pause?**

*Every other turn in my async tools loop ends with a `user` message, so when the Messages API returned `stop_reason` `pause_turn` I planned to tack on a nudge. The response has an `mcp_tool_use` block with nothing answering it.*

Skip the nudge. For a `pause_turn` response with a `server_tool_use` or `mcp_tool_use` block that has no result, add the response to `messages` and send the request with that response as the last entry. No `user` message follows it. The API runs the outstanding call when it receives that request.

If one of your async jobs has finished meanwhile, keep its late result until you get a response that isn't paused, and send it after that one.